In a voice product there is no screen to glance at, so a pause while Claude thinks or uses a tool is simply dead air. A text interface has a similar empty stretch. The application can cover this from its own side, apart from anything that the Claude API streams. For a visual UI, the technique is a status line naming the current tool; for voice, it is a short spoken holding phrase at the start of a tool call.